`connection_timeout_ms`, `connection_max_attempts` and `connection_retry_delay_ms` are the customizable settings for the initial WebSocket connection of a Zoom RTMS (Real-Time Media Streams) bot in the partner-built Zoom plugin's RTMS bot guide, from Anthropic's knowledge-work-plugins repository. By default the handshake times out after 10 seconds, the bot makes at most 5 attempts, and the delay between retries is a constant 5 seconds.

```javascript
connection_timeout_ms: 10000,        // Handshake timeout (default: 10s)
connection_max_attempts: 5,          // Max connection attempts (default: 5)
connection_retry_delay_ms: 5000,     // Constant retry: 5s (default: 5s)
```